Two numbers drive the math that maps Claude's returned coordinates back to an original: the uploaded image's width and height in pixels. An image file sent to the Claude API supplies both, and from them you can compute the resized dimensions Claude worked with. A PDF upload does not, because its pages become images on the server at a size outside your control. Rescaling after the response therefore does not apply to PDFs. The workaround is to render each page to an image in your own code and use the pre-resize approach.